An aquarium's water-quality agent reads sensor data through an MCP server that is guarded by OAuth. The agent is not acting for any staff member; it should be recognized under its own identity. So far the team has created a long-lived client secret for it, and someone has to keep that secret somewhere and remember to replace it.

Claude Managed Agents offers workload authorization grants for this case. They are part of vaults, the feature that stores credentials for third-party services. A workload authorization grant is signed and short-lived, and it lets an agent call an OAuth-protected MCP server as itself. With grants, the aquarium team has no secret to store. Credentials that belong to individual users are the other case, registered once in a vault and referenced by ID at session creation.